**Q: Design handed me a 3,000 × 1,000 SVG wordmark for our Linked billing app. Will it upload, and what happens if I leave it out?**

That file misses on format, shape, and size. A Linked billing OAuth app (beta) takes a square PNG or JPEG logo, 256 to 2,048 pixels a side and no larger than 2 MB, so ask for something like a 1,024-pixel square PNG. The logo saves at once when you upload it. The homepage behaves differently: you enter it on the app's **Appearance** tab in the Claude Console and have to click **Save changes**. If you skip the logo, customers see your app's initials instead.